C#'s `runner.PushMessages(...)` shares its name with the `pushMessages` take-over in TypeScript and PHP, where pushing the assistant turn and a `tool_result` for every call stops the tool function. On the C# tool runner (beta) for the Claude API, the function still runs after the call. To deny a tool call in C#, put the check inside `Run` and return a "user declined" result instead of executing.

```csharp
runner.PushMessages(...)  // does not stop the function
```